Testers of a board-game rules referee built on Claude Sonnet 5.6 report that the reasoning area stays empty for a while and fills late. The Python developer has already requested summaries with `thinking={"type": "adaptive", "display": "summarized"}` and is checking for a buffering fault. The timing comes from the model. When streaming from the Claude API, Claude Opus 5.6 and Claude Sonnet 5.6 deliver a thinking summary only when its thinking block, the section of the response holding the reasoning, finishes.

The interface can be designed around that. A `content_block_start` event whose `event.content_block.type` is `"thinking"` signals that the block has begun, so the referee can show a "Thinking..." label at that point. The summary text, read from `event.delta.thinking` in `thinking_delta` events, can replace the label after the block completes.